Open, send, loop: a Java program follows those three steps to stream a Claude Managed Agents session over server-sent events (SSE). A try-with-resources block holds the stream, the prompt is sent within that block, and an enhanced `for` consumes the events, a form that works from Anthropic Java SDK 3.3.0 onward. The resource being opened comes from the beta method `streamStreaming`, called with the session's ID.

```java
try (var stream = client.beta().sessions().events().streamStreaming(session.id())) {
    client.beta().sessions().events().send(session.id(), EventSendParams.builder()
        .addEvent(BetaManagedAgentsUserMessageEventParams.builder()
            .addTextContent("Review the auth module")
            .build())
        .build());
    for (var event : stream) {
        if (event.isSessionStatusIdle()
            && !event.asSessionStatusIdle().stopReason().isRequiresAction()) break;
    }
}
```